**Q: A Claude tier cleared my eval floor at medium effort. For completeness, should I still run it at high before moving on? The goal is lower cost.**

Skip it. In a cost search, once a tier passes the quality floor at some effort level, every higher-effort cell on that tier costs more than the passing cell. The passing cell is now the incumbent, the configuration to beat on cost, and a pricier cell can't beat it whether it clears the floor or misses it. The argument rests purely on cost and assumes nothing about quality, so it holds even when quality is non-monotonic in effort, rising and falling as effort goes up. Spend the eval budget on the next tier down, in cells projected cheaper than the incumbent.